A new hire inherits a Windows meeting app written in C# and needs to understand how a button click ends up calling native video code. The Zoom plugin's guide "SDK Wrappers and GUI Integration," in Anthropic's knowledge-work-plugins repository, describes a three-layer Windows architecture for using the Zoom SDK from C#/.NET.

The top layer is the C# application, built with WPF, WinForms or .NET. The middle layer is a C++/CLI wrapper, `zoom_sdk_dotnet_wrap.dll`. The bottom layer is the native Zoom SDK, `videosdk.dll` or `sdk.dll`. Two boundaries separate them: a managed/unmanaged boundary lies between the C# layer and the wrapper, and a native C++ interface lies between the wrapper and the SDK.

The middle layer exists because the native Zoom SDKs are written in C++. His button click starts in C#, crosses into the wrapper, and reaches the SDK through native C++.